Choosing where user profiles live matters on Amazon Bedrock and Claude Models on Google Cloud (Google managed), since both use profiles created in an Anthropic organization on another platform, and you can't undo an account or project link yourself. The usual choice is an organization on the Claude API. If you can accept that restrictions and bans won't always be reported, a second option is an organization on Claude Platform on AWS.